Searching a Rust project for `AnthropicBedrock` turned up nothing, which puzzled Ilya. His drone-photography report builder calls Claude on Amazon Bedrock (`bedrock-runtime`), and he wants each request tied to the surveying firm that ordered it.

That calls for a user profile ID, which attributes a request to an end customer. The SDK client for `bedrock-runtime` that accepts it is named `AnthropicBedrock`, but several languages call it something else:

| Language | Name |
|---|---|
| Rust | `bedrock::Client` |
| C# | `AnthropicBedrockClient` |
| Go | `bedrock.WithLoadDefaultConfig()` |
| Java | `BedrockBackend` |
| PHP | `Bedrock\Client` |
| Ruby | `Anthropic::BedrockClient` |

It comes from the same SDK package for Amazon Bedrock as the `bedrock-mantle` client, so Ilya looks for `bedrock::Client` there. The latest version takes the ID as the `bedrock-mantle` client does; an earlier one leaves requests unattributed unless the ID is added by hand. He checks which models need an earlier SDK version before upgrading.